# The customize skill in Anthropic's regulatory-legal plugin

Anthropic's claude-for-legal repository on GitHub includes the regulatory-legal plugin, which watches regulatory feeds, compares new regulations against a team's policy library and surfaces gaps. The plugin relies on a regulatory practice profile, first built by a setup conversation called the cold-start interview. The skill invoked as `/regulatory-legal:customize` exists for later edits to that profile. A user can alter a single item, such as a watched regulator, a materiality threshold or a feed source, without repeating the entire interview and without editing YAML by hand.

The skill is intended for requests worded like "change my [thing]", "add a regulator", "update my watchlist", "edit my threshold" or simply "customize". It takes an argument, which can be either the name of a profile section or a description of the desired change.

Its first instruction to Claude is to read two files: the plugin config at `~/.claude/plugins/config/claude-for-legal/regulatory-legal/CLAUDE.md` and the shared `~/.claude/plugins/config/claude-for-legal/company-profile.md`, which sits one level up. When the plugin config is missing, or when it still holds `[PLACEHOLDER]` values, Claude is to send the user to `/regulatory-legal:cold-start-interview`, since customize only adjusts a profile that already exists.

With a valid profile loaded, Claude is told to present a grouped map in which each current value gets a one-line summary. The map has nine groups: Company / who you are, Regulators we watch, Policy library, Materiality threshold, Gap response process, Feed configuration, People, Workflow and Integrations. Claude then asks the user to pick a section or describe the change in their own words.